# Worked example: a follow-up question to a hosted Agent SDK agent

The Claude Cookbook notebook "Hosting your agent" records a conversation with a Python Claude Agent SDK research agent, running `claude-sonnet-4-6` behind a FastAPI server in Docker. The first prompt, posted to `/sessions/demo-1/messages`, asked for the three most interesting AI agent trends. The second prompt makes sense only with memory of the first:

```bash
curl -N -s -X POST http://localhost:8000/sessions/demo-1/messages \
  -H 'Content-Type: application/json' \
  -d '{"prompt":"Tell me more about the second one."}'
```

The caller sent no history. Reusing `demo-1` in the path was enough for the server to resume the session, and `claude-sonnet-4-6` searched the web for context engineering, the second trend in its earlier list.

Both turns opened with the SDK's `init` system message, which is emitted at the start of every turn. Along with `session_id`, it lists `cwd`, `model`, `tools`, `mcp_servers`, `agents`, `skills`, `plugins`, `slash_commands`, `permissionMode`, `output_style`, `apiKeySource` and `claude_code_version`. The `session_id` in both was `77597263-a169-4236-b3d4-8ec14f90fd2b`. That value is the SDK's own generated UUID rather than `demo-1`, and it appeared again after a later container restart.

Each turn finished with a result message:

| Field | Turn 1 | Turn 2 |
|---|---|---|
| `subtype` | `"success"` | `"success"` |
| `is_error` | `false` | `false` |
| `stop_reason` | `"end_turn"` | `"end_turn"` |
| `num_turns` | 3 | 3 |
| `duration_ms` | 20980 | 26895 |
| `duration_api_ms` | 20812 | 26791 |
| `total_cost_usd` | 0.0502906 | 0.08444499999999999 |

The result message also repeats `session_id` and carries a `usage` object.